Suppose a company already runs a private root that issues certificates for many internal services and wants to reuse it for a Claude Enterprise MCP tunnel. That root fails the rule on use, because a tunnel's certificate authority (CA) must be dedicated to the tunnel. What fits is a CA that is private, is a self-signed root, and is used for the tunnel alone.